A corporate associate keeps pasting deal details from her firm's matter workspace into Claude by hand, and she wonders whether Claude could draw on that workspace directly. Her firm runs its matters in HighQ, and the Claude marketplace lists a plugin for exactly that system. The plugin is called HighQ, and its tagline reads "Securely search your HighQ matter data". According to the listing, it connects Claude to the matters a team already manages in HighQ, so that legal matter context can be brought directly into Claude workflows. For the associate, this means the information her team has already stored in HighQ becomes something Claude can retrieve while she works. She finds the HighQ plugin on the Claude marketplace and uses the "Add to Claude" button on its listing.